**My diff of the two requests is all formatting noise. What should I compare?**

*A Claude fallback credit retry is rejected. One body is pretty-printed and the other is minified with keys shuffled, so I'm about to force byte-identical JSON.*

Skip that work, because key order and whitespace don't matter. For both the refused request and the retry, log two things: the request body and the `anthropic-beta` header. Compare the bodies by content, looking for a field or message that changed or thinking blocks that your code removed. Then compare the headers. A beta that appears on only one request can fail the match with the same message as a body difference. Fallback credit itself is a beta, enabled with `fallback-credit-2026-07-01`.